Once the finished `agent.message` for some `id` has come in, a Claude Managed Agents (beta) client can delete that message's preview buffer without worrying about late fragments: the same stream connection sends nothing more for that `id`. A buffer is likewise not re-announced midway, because one connection emits no more than a single `event_start` (the event announcing a previewed message) per `event_id`. Both promises are scoped to one connection. They underpin the accumulate-and-reconcile pattern, in which live-preview text is collected and then replaced by the buffered event.